`F<n>` ids in the Claude Security plugin's report, such as F1 and F2, are copied exactly from each finding's `id` in `findings.json`. Findings arrive already in report order, so the plugin's report spec forbids renumbering, reordering or inventing an id. A gap in the numbering is a candidate the verification panel did not keep under that id. It may be called rejected only when a complete panel refuted it, and never when `coverage.adversarialCasualties`, `coverage.preExisting` or `coverage.lostCandidates` names it.